Filtering by signal, score, segment or CRM data works on accounts already in a Common Room workspace, and every firmographic (company attribute) filter applies to them too. Their object type is `Organization`. For net-new companies the choice is narrower: the partner-built Common Room plugin's Prospector usage guide, in the GitHub repository anthropics/knowledge-work-plugins, allows just firmographic filters and technographic (technology in use) filters on the type named `ProspectorCompany`.